The Sigma connector for Claude supports three ways of working, according to its Claude marketplace listing. A user can search across their organization for relevant data, can iterate on complex questions, or can kick off agentic workflows by calling a Sigma agent. The connector's tool list includes `search` and `call_agent`, and users reach their Sigma data directly from the Claude interface.